Winning the Core Maintainer vote is not enough to get an MCP (Model Context Protocol) proposal into the coming specification release. The proposal also has to reach Final status and have everything merged: specification wording, schema changes where applicable, its changelog entry, the finished reference implementation, and conformance tests where SEP-2484 calls for them. The deadline for all of this sits 2.5 months ahead of release day, and SEP-3398 (accepted 2026-10-14) calls it soft freeze.